**Halting Claude while it works in your own tools**

If you made a request in a channel and want Claude to quit while it is working in your personal connectors, look for Claude's message announcing that it is going to use them. Personal connectors are tools from your own Claude account, where Claude acts under your name. Beneath that message, Claude Tag offers a control for this purpose: select Stop.